Listing a site in a tool's `allowed_domains` does not guarantee access in Claude Managed Agents. If `web_search` allows `arxiv.org` but a second, organization-wide list excludes it, no results from that site come back, because both lists must permit a result. For `web_fetch`, exclusion by either list produces an error result, whether it hits the original URL or a redirect target. That second list is the organization's domain restrictions for the web tools, set in the Console.